**Where's the token counter in Managed Agents? I can't find it.**

*I've been hunting for a setting or method that measures input before it goes out. Am I missing something obvious?*

You aren't missing it: Managed Agents does not offer token counting. Counting a message's tokens before sending it to Claude is a Messages API capability, served by `/v1/messages/count_tokens`. It accepts the same structured inputs used to create a message, with a few exceptions: server tools other than the advisor tool, the MCP connector, and `url` or `file` sources for images and documents return an `invalid_request_error`.

With the Python SDK on the Claude API:

```python
import anthropic

client = anthropic.Anthropic()

response = client.messages.count_tokens(
    model="claude-opus-5-6",
    messages=[{"role": "user", "content": "Outline a release checklist."}],
)

print(response.json())
```

The response holds `input_tokens`, an estimate for a Messages API request that can differ slightly from actual usage.